The transport-level `401` is the signal that drives lazy authentication on an MCP connector for Claude, the pattern where sign-in is postponed until a protected tool is called. Transport-level means that the HTTP request itself fails with `401 Unauthorized` and a `WWW-Authenticate` header. On receiving it, Claude pauses the tool call, runs the OAuth flow, and retries the same call.

```http
HTTP/1.1 401 Unauthorized
WWW-Authenticate: Bearer error="invalid_token", error_description="Authentication required for this tool", resource_metadata="https://example.com/.well-known/oauth-protected-resource/mcp", scope="orders:read"
```

A tool error carried inside a `200` response has none of these effects.